`quickstart-roadtrip-planner-env` is the environment name used by the road trip planner quickstart (anthropics/claude-quickstarts, `managed-agents/roadtrip-planner`). Claude Managed Agents requires environment names to be unique per workspace. When an environment with this name already exists in the workspace, usually from an earlier run of the quickstart's old setup, `./agents/setup.sh` stops with a 409, and `ant apply` can't adopt the existing one. To get past it, change `name` in `environments/roadtrip-planner.yaml` and re-run, or archive the old environment in the Console first.